Taking control of another participant's camera in a Zoom Meeting SDK app can go three ways in the Zoom plugin's example. No such user or no controllable camera leaves nothing to work with, so the function returns. Existing control, reported by `CanControlCamera()`, lets movement begin immediately. Missing control requires `RequestControlRemoteCamera()`, with the answer arriving later in a result callback. Both methods belong to the helper that `GetMeetingCameraHelper(targetUserId)` supplies.

```cpp
IMeetingCameraHelper* cameraHelper = videoCtrl->GetMeetingCameraHelper(targetUserId);
if (!cameraHelper) {
    return;
}
if (!cameraHelper->CanControlCamera()) {
    SDKError err = cameraHelper->RequestControlRemoteCamera();
    // Wait for callback to confirm permission granted
    return;
}
```